While your code prepares a summary in the background, a Claude Fable 5.1 conversation may keep going and gain new turns. Once your summary replaces the old messages, the thinking blocks in those new turns don't pass validation. Deleting early messages and keeping the later ones leads to the same result, and so does keeping turns by pausing after compaction at a token threshold. All three failures come from the prefix check, which Claude models with preserved thinking run on the thinking blocks a request returns to them.